`X-Claude-User-Agent` is a header that the Claude for Office add-in sends on every request to the bootstrap endpoint, the admin-hosted service that returns per-user config. It identifies the Office host that the add-in is running in. In `claude-<app>/<version>`, `<app>` is one of `word`, `excel` or `powerpoint`, and `<version>` is the add-in build. The endpoint can read it to return different skills or MCP servers per Office product, or to gate the add-in to specific hosts for a user.

```
X-Claude-User-Agent: claude-excel/1.4.2
```